Reusing a helper such as the one below as middleware for the Anthropic PHP SDK requires a rewrite first:

```php
function (RequestInterface $request, \Closure $next, string $label = 'default'): ResponseInterface {
    return $next($request->withHeader('my-header', $label));
}
```

It looks like a two-argument middleware with a private setting, yet `$label` never keeps its default. Middleware is code run around each HTTP request, and each time the SDK invokes it, the third position gets the request's `Anthropic\RequestOptions`. Move the setting out of the parameter list, or leave that position for `?RequestOptions $options = null`.